**One retry timer copied to the wrong place**

After adding a delay-and-retry step for cloud transcripts, a developer at a bike-share operator saw failures drop. She copied the step to the code that reads sessions from employees' laptops, and nothing improved.

The Claude Compliance API treats the two kinds differently. Remote sessions run in the cloud and can have a `pending` status. `Remote session not found.` is returned until such a session starts, and then it clears. Local sessions run on users' machines and have no provisioning (`pending`) state, so `Local session not found.` has no transient form.

For remote IDs, she should retry only when `GET /v1/compliance/apps/sessions/remote` shows `pending`, since deleted sessions return the same 404. For local IDs, she should remove the timer and check `GET /v1/compliance/apps/sessions/local`. A separate message, `Local sessions are not available.`, can be temporary.